**Q: My MCP server dies on its very first line, `from mcp.server.fastmcp import FastMCP`. I copied it exactly, and I assumed FastMCP was always part of the official Python SDK. What changed?**

Check which version of the MCP Python SDK you have installed. That import belongs to version 1. Version 2 renamed `FastMCP` to `MCPServer`, so the line fails on version 2 even when it is typed correctly.

To keep using code written around `FastMCP`, install version 1 with the requirement `"mcp[cli]<2"`. On that version, the import works and you can create the server as usual:

```python
from mcp.server.fastmcp import FastMCP

mcp = FastMCP("DocumentMCP", log_level="ERROR")
```